Which imports does a Java class need in order to upload a PDF to the Claude Files API and attach it to a message? Two SDK packages are involved. The message-side class that points at the file, `DocumentBlockParam`, comes from `com.anthropic.models.messages`. The upload-side classes, `FileUploadParams` for the request and `FileMetadata` for the result, come from `com.anthropic.models.files`. This applies to the non-beta Files API in the Anthropic Java SDK, version 2.56.0 and up.

```java
import com.anthropic.models.messages.DocumentBlockParam;
import com.anthropic.models.files.FileUploadParams;
import com.anthropic.models.files.FileMetadata;
import java.nio.file.Paths;
```